**Three pieces of text the agent sees about a store**

What a memory store is called and what it contains are set on the store itself, as `name` and `description`. How the agent should treat the store in one session is a separate piece of text, supplied at attachment and shown to the agent together with the other two. In Claude Managed Agents, where memory stores are a beta feature, that third piece can be omitted and holds at most 4,096 characters. It goes in the `instructions` field of the session's `memory_store` resource.